**Desktop extensions and systems behind the firewall**

Desktop extensions let Claude Desktop connect to internal wikis, JIRA, Confluence and other systems behind a company's firewall. A desktop extension is an installable package that runs a Model Context Protocol (MCP) server locally on the user's machine. It accesses these internal resources without exposing them on public infrastructure.